**Is a user message required when starting a thread from a summary?**

*Q: My Claude message thread just compacted. I've always opened conversations with a user turn, so do I have to invent one for the new thread?*

You don't. With threshold compaction (beta), the create request can consist of one `assistant` message holding the `compaction` block:

```json
{
  "model": "claude-opus-5-6",
  "max_tokens": 16000,
  "cache_control": { "type": "ephemeral" },
  "system": "You are a support agent for Acme. Keep replies short.",
  "thread": { "type": "create" },
  "context_management": {
    "edits": [{ "type": "compact_20260112", "pause_after_compaction": true }]
  },
  "messages": [
    {
      "role": "assistant",
      "content": [
        { "type": "compaction", "content": "Summary of the conversation: ..." }
      ]
    }
  ]
}
```

Include the thread's `system` prompt and its `tools`, and send the same beta headers as before: `message-threads-2026-08-12` and `compact-2026-01-12`. The edit keeps `pause_after_compaction` set to `true`. Use the block only if its `content` isn't `null`.